Before writing any application code for a library's book-recommendation kiosk, Priya wants a single test message to Claude from her terminal, sent in the kiosk project's workspace. Her personal API key is scoped to the organization, so she has to say which workspace the command runs in.

The `ant` CLI sends a Messages request with `ant messages create`:

```bash
ant messages create \
  --workspace-id wrkspc_01... \
  --model claude-opus-5-6 \
  --max-tokens 1024 \
  --message '{role: user, content: "Hello, Claude"}'
```

The `--workspace-id` flag names the target workspace and must hold a `wrkspc_...` ID. `--model` selects `claude-opus-5-6`, `--max-tokens` is set to 1024, and `--message` carries a user turn with its `role` and `content`. If she would rather not repeat the workspace flag, she can set `ANTHROPIC_WORKSPACE_ID`, which `ant` reads automatically.